To spot what changed, a veterinary clinic network's export script downloads the full claude.ai chat list every week and diffs it against last week's file. The Compliance API for Claude Enterprise organizations has a recommended pattern that replaces the diff.

List chats organization-wide by omitting `user_ids[]`, and set `order_by=updated_at`. Walk forward, save the final page's `last_id` cursor, and send it as `after_id` when the next run starts:

```bash
curl --fail-with-body -sS -G \
  "https://api.anthropic.com/v1/compliance/apps/chats" \
  -H "x-api-key: $ANTHROPIC_COMPLIANCE_ACCESS_KEY" \
  -H "anthropic-version: 2026-10-21" \
  --data-urlencode "order_by=updated_at" \
  --data-urlencode "after_id=$SAVED_LAST_ID"
```

The loop covers every user without enumerating users first. Each run returns brand-new chats along with older ones that received a message, moved into or out of a project, or were deleted in claude.ai. Other edits, a rename for example, are not guaranteed to resurface a chat. Process the results idempotently by chat `id`.